**One backslash or two before `@` in an `ant` value?**

Look at how the string is quoted inside the YAML or JSON and ignore the shell's quoting around it. A handle meant as literal text in a Claude API request must be escaped when it starts a value in a stdin document or a structured flag like `--message`, since the `ant` CLI treats a leading `@` as a file reference. Single-quoted or unquoted YAML takes `\@username`. Double-quoted YAML or JSON takes `"\\@username"`.